Anthropic's information on its data retention practices is where paid customers of the Anthropic API can learn how the data they send through the API is kept. Data retention refers to the storing of data after it has been submitted. This information matters to paid API customers in particular because Anthropic does not support ad hoc deletion for them, that is, removing chosen items such as a single conversation on request.